**Decision guide: release status of four Claude Platform items, autumn 2026**

Release status affects which names to call and which models to plan around. Find the case that matches your project.

**You manage an organization from code.** Use `client.organization` in the SDKs or `ant organization` in the CLI. From September 30, 2026, these Admin API areas are out of beta: organization info, members, invites, workspaces, API keys, rate limits, service accounts, workload identity federation, customer-managed encryption keys, and compliance settings. The change shipped in Python 1.10.0, TypeScript 0.130.0, C# 12.52.0, Go 1.77.0, Java 2.67.0, PHP 0.53.0, and Ruby 1.75.0, and in `ant` CLI 1.37.0. Existing calls to `client.beta.organization` or `ant beta:organization` can stay on these releases, which keep both.

**You read Claude for Microsoft 365 sessions through the Compliance API.** The local session endpoints, which cover sessions on users' machines, have been out of beta since September 24, 2026, for Excel, PowerPoint, Word, and Outlook sessions. Their `product_surface` values start with `office_agents`.

**You are choosing a model for Dreams.** Dreams is a research preview. On October 1, 2026, it added support for Claude Opus 5.5, Claude Fable 5.1, and Claude Sonnet 5.5.

**You call Claude Sonnet 4.5.** Plan around its deprecation, announced on September 30, 2026. The model `claude-sonnet-4-5-20250929` has a scheduled retirement date of November 30, 2026, on the Claude API, and Anthropic recommends moving to Claude Sonnet 5.5.